On the train, Omar uses the Claude mobile app to send a prompt to the Claude Code session running on his office workstation, asking for a chart page. When he reaches his desk he expects a new browser tab waiting on that machine, finds none, and assumes the publish failed.

The missing tab is expected behavior for Claude Code artifacts, the live pages Claude Code publishes to a private claude.ai URL. Normally the browser opens after the first publish. When the prompt arrives through Remote Control, whether from claude.ai, Claude Desktop, or the Claude mobile app, no tab opens on the machine running the session. The browser opens there the next time Claude publishes that artifact from a prompt typed at the terminal. So when Omar types a follow-up at the workstation that makes Claude publish the artifact again, the page opens.